A team whose repeatable workflow in Claude Cowork needs task instructions, access to outside apps, and subagents can get those pieces as one package. Skills provide the instructions, connectors provide the app access, and the bundle that holds them together with subagents is called a plugin. Employees find these bundles in their organization's private marketplace, which is where Claude Cowork makes plugins available to them.